Reaching many Slack channels at once does not lower a Claude Tag Bundle's rank. If a rule in claude.ai applies the Bundle across many channels, Agent Proxy in an Anthropic-hosted environment treats it the same as a Bundle attached straight to the channel, so its allow and block entries are checked first. A Bundle meant to cover every workspace while yielding to channel and workspace Bundles, and still coming before organization-wide ones, belongs at the third level, your Slack defaults. Domain entries are managed with the Claude Tag API (beta, Claude Enterprise only).